Before migrating its inference traffic, an energy-monitoring company wants to know whether automated reviews of agent sessions will survive the move. It runs self-hosted Claude Managed Agents and is weighing Google Cloud against Microsoft Foundry.

Risk detection supports four inference providers: the Claude API, Amazon Bedrock, Claude Models on Google Cloud (Google managed), and Microsoft Foundry. Both candidates qualify, each with a setup step.

For Claude Models on Google Cloud (Google managed), edit the organization policy named below and allow the value that follows it:

```
constraints/vertexai.allowedPartnerModelFeatures
publishers/anthropic/models/claude-haiku-5-5:structured_outputs
```

For Microsoft Foundry, compare your deployment's name with the model ID. When the two differ, map the model ID. The company should add the matching step to its migration checklist for whichever provider it picks.